**Q: Deploy steps for the GL Reconciler managed agent?**

Export three environment variables, then run the deploy script from the template's directory, `managed-agent-cookbooks/gl-reconciler` in Anthropic's anthropics/financial-services repository:

```bash
export ANTHROPIC_API_KEY=sk-ant-...
export GL_MCP_URL=...           # read-only GL MCP
export SUBLEDGER_MCP_URL=...    # read-only subledger MCP
../../scripts/deploy-managed-agent.sh gl-reconciler
```

`ANTHROPIC_API_KEY` holds your API key. `GL_MCP_URL` points to a read-only MCP for the general ledger, and `SUBLEDGER_MCP_URL` points to a read-only MCP for the subledger. The script takes the agent's slug, `gl-reconciler`, as its argument. It uploads skills, creates the leaf workers and calls `POST /v1/agents` with the resolved config.